A developer at a mining-equipment manual search product is writing one function that answers whether a client qualifies for Anthropic's program. His first draft looks the name up in Anthropic's file and returns right away on a hit.

Eligibility for Enterprise Frontier Safeguards (EFS) has gates that come before the lookup. The function should run them in this sequence:

1. Confirm that the client has a direct agreement with the platform. Any other client is treated as a customer without EFS.
2. Apply any criteria that Anthropic approved in writing, if the platform has them.
3. Match the client against Anthropic's EFS eligibility list on the platform's own systems.

For a client with a direct agreement, a match means the platform can mark their user profile as eligible. No match means asking the Anthropic account team.